**Handing the key creation for Claude's customer-managed encryption to a contractor. Bare minimum they need from me?**

Two AWS permissions and one identifier. For customer-managed encryption keys (CMEK) with AWS KMS, the person creating the key must be able to create keys and set their key policies, which means `kms:CreateKey` and `kms:PutKeyPolicy`.

They also need your Anthropic organization ID, because it goes into the key policy. Send the UUID alone, with the `org_` prefix removed. In the policy it replaces the placeholder in this condition:

```json
"Condition": {
  "StringEquals": {
    "kms:EncryptionContext:anthropic:org_uuid": ["<ORGANIZATION_UUID>"]
  }
}
```

Once the key exists, ask them for its ARN, which whoever adds the key in Claude needs.